On a live onboarding call, a brewery's owner clicks approve in an inventory-forecasting tool, and the server log shows `unauthorized_client`. The developer would rather not ask the owner to go through the approval a second time.

She may not have to. In Linked billing, the Claude Platform beta where customers pay through their own Claude organization, linking ends with your back end exchanging a one-time code for a connection to the customer's organization. When the OAuth app has no default workspace, the workspace where customers' access tokens run, the exchange fails with that error.

This refusal leaves the code unused. The developer opens the app's **Client authentication** tab in the Claude Console, chooses a default workspace, saves, and sends the same code again within its 5 minutes. Time is tight, since a saved change can take a few minutes to reach `auth.claude.com`.